When Anthropic and Teach For America joined forces on training for school teachers, the outcome was a course on Claude Academy. Anyone asking which Claude Academy course resulted from that partnership is looking for AI Fluency for K-12 Educators, which aims to help educators use AI in their teaching practice.